**Being asked to sign in again about once a month in Office**

A prompt to sign in again 27 to 30 days after the last sign-in is expected behavior for Claude for M365 users with a claude.ai account, no matter how often they open the add-in. Members of organizations that manage it from the Enterprise Admin Console see the same expiry. A prompt can arrive before that window too. Two examples of causes are revocation of the sign-in and a sign-out in another task pane that uses the same storage.